Amara writes Model Context Protocol (MCP) servers in her spare time and holds no title in the project. She believes one protocol feature is fully covered by a newer one and should be retired, but she assumes only insiders may suggest that, so she has been hoping a maintainer notices.

She can propose it herself. Under SEP-2596, MCP's feature lifecycle policy (created 2026-04-17), any contributor may propose a deprecation, an extension of its timeline, or a restoration of the feature to Active. The proposal goes through the SEP process, which handles MCP specification changes. Sponsorship is the restricted part: the sponsor is a Maintainer or Core Maintainer, and approval belongs to the Core Maintainers.

Her deprecation SEP MUST identify the feature, state the rationale, document the migration path (or say none is required), and specify a minimum deprecation window of at least twelve months.